Priya maintains `deploy-kit`, a Claude Code plugin that calls an MCP tool from a second plugin, `secrets-vault`. She has tested only the 2.1 line and wants her users to receive its patches without jumping to 2.2.

A plugin dependency with a version constraint (a semantic-version range) does this. She declares it in `.claude-plugin/plugin.json`:

```json
{
  "name": "deploy-kit",
  "version": "3.1.0",
  "dependencies": [
    { "name": "secrets-vault", "version": "~2.1.0" }
  ]
}
```

For a git-backed dependency, Claude Code resolves the range against git tags named `<plugin-name>--v<version>`. It looks on the repository that hosts `secrets-vault` for the highest `secrets-vault--v` tag satisfying `~2.1.0`. A colleague whose Claude Code version isn't supported by that release can get an earlier release that still satisfies `~2.1.0`. Tag resolution applies only to git-backed sources, so Priya should check that the `secrets-vault` maintainer tags releases.